A document processing route often mixes jobs of very different difficulty: classifying each incoming file, drafting updates for clients, and writing responses to RFPs (requests for proposal). A single Claude model need not cover all three. The classification can go to Claude Haiku 4.5, the client updates to Claude Sonnet 5, and the RFP responses alone to Claude Opus 5. Picking the model per task within one endpoint in this way is the recommended routing pattern for production apps built on Claude.